**Checking a scheduled run at a glance**

Finding out whether the most recent run of a scheduled task failed, needs an answer, hasn't been read yet, or is still in progress doesn't require opening the run in Claude Desktop on third-party (3P). Those four states show as a mark on the task's row. Such rows exist for scheduled tasks in the Claude tab that are turned on, one row per task, and they're located in the sidebar.